A small publisher wants Claude Cowork to visit unfamiliar blogs and gather reviews, and he asks what stops a malicious page from hijacking the task.

The threat is prompt injection, where instructions hidden in a webpage try to redirect Claude. Any AI agent that acts in a browser can be targeted this way. The built-in browser in Claude Cowork, part of the Claude Desktop app, runs the same safeguards as the Claude in Chrome extension. Claude asks permission before acting on a site for the first time, high-risk sites are blocked, and every action runs through safety checks that compare what Claude is doing with what he asked for.

These safeguards reduce the risk but can't remove it. He should start with sites he trusts, stay close to tasks with real consequences, and stop the task if something looks off.